**What evidence leads to which Claude Code suggestion**

A suggestion of context7 MCP for docs follows from external APIs such as Stripe, OpenAI or AWS SDKs. Database or backend MCP servers trace back to Prisma, Supabase, Convex or raw SQL, while API documentation tools trace to Express, FastAPI or Django. Playwright MCP and frontend skills are prompted by React, Vue, Angular or Next.js, and the project's language or framework shapes the choice of hooks and MCP servers (external tool integrations). These pairings are among the "Key Indicators to Capture" in `claude-automation-recommender`, a skill in the claude-code-setup plugin.